**Our `cost_code` tag only accepts listed values and mine is missing. How do I add it from Python?**

In Claude Enterprise project tags, a tag key (a reporting category for claude.ai projects) with `allow_any_value` set to `false` takes only the values on its list. Add yours through the Admin API, passing the tag key's ID rather than its name. The API is in beta, and the Python SDK sends the `ce-project-tags-2026-10-09` header for you.

```python
import anthropic

client = anthropic.Anthropic()

tag_value = client.beta.organization.apps.project_tag_keys.values.create(
    "tkey_011CApj74oBi3YEPAowfXi4W",
    value="CC-4410",
)

print(tag_value.value)
```

The response is a `project_tag_value` object showing the value as it stands on the list, with `project_tag_key_id`, `value`, `created_at` and `archived_at`. The client reads your Enterprise Admin API key from `ANTHROPIC_API_KEY`, and `POST` requests need the `write:project_tags` scope.